Unexpected `400` errors can appear in a Claude API application that has nothing to do with protected health information (PHI) when that application shares an organization with HIPAA workloads. Moving the application to its own organization is the remedy, since workloads without HIPAA requirements should not run alongside those that have them. The cause is that HIPAA readiness is enforced across a whole organization, reaching every workload inside it.